**A too-long reason or a bad identifier: is the request still blocked?**

Suppose the AI security server behind a Claude Enterprise organization's Inference hooks, the service that gives Anthropic allow or deny verdicts, answers HTTP 200 with a 700-character explanation and an identifier containing spaces. The request stays blocked. The explanation in `deny_reason` is cut to its 500-character limit. The identifier in `reference_id` breaks the allowed set `[A-Za-z0-9._:/-]`, so it is removed without any notice. Anthropic still acts on `"action": "deny"`, because formatting faults in those two fields never cancel a denial.